# Briefing for a budget meeting: Claude Opus 5.5 coding costs, one pass or two

A finance partner asked what evidence supports running coding tasks at low effort first. Effort is the setting that trades cost for intelligence. The evidence is Anthropic's Claude Opus 5.5 runs of September 19 to 20, 2026, on its subset of SWE-bench Pro, a public software engineering benchmark.

**Single pass.** Lowering effort saved money and lost some score. With `high` as the yardstick, the model's default, `medium`, came in at about 70% of the cost per task and about 2.5 points lower. The `low` setting cost about a third and scored about 8 points lower.

**Two passes.** Anthropic also worked out, task by task, what happens when only the failed tasks are run again at `high`.

| Policy | Solved | Cost (USD) |
| --- | --- | --- |
| `low`, then `high` on failures | 96.4% to 97.5% | about $0.17 |
| `medium`, then `high` on failures | 96.0% to 97.1% | about $0.24 |
| `high`, then `high` on failures | 96.9% | $0.31 |
| Everything once at `high` | 94.8% to 95.8% | $0.29 |

Starting at `low` was the cheapest of the four policies, and it solved more than a single pass at `high`. The 8-point deficit of `low` alone disappeared once its failures got a second attempt. A team adopting the policy needs a way to tell which tasks failed.

**What the dollars represent.** Costs follow the way a customer's organization is metered with prompt caching. In each request, the prior prompt is priced as a cache read and the new tokens as a 5-minute cache write. The counts came from the runs' own usage records and were checked against a customer ledger. Because the benchmark is public, the comparison should be confirmed on the team's own tasks.